Dynamic workflow runs in Claude Managed Agents (beta) handle work with many pieces, such as hundreds of documents, and their threads cross-post tool calls to the primary thread as subagent threads do. The client answers those calls as each event arrives. It does not wait for a `requires_action` idle before sending `user.tool_confirmation` or `user.custom_tool_result`.